Zoran Davis is tidying his engineering org's Claude settings and treats an old Slack workspace as harmless clutter. His plan is to unhook it now and reattach it later if anyone complains.

Disconnecting a workspace from Claude Tag, Claude's Slack integration, is not a pause. Anthropic deletes:

* the workspace's sessions and transcripts, members' direct-message conversations with Claude there included
* its channel, workspace and direct-message memory
* routines set up in its channels, plus artifacts published from them
* its scopes (the workspace and channel settings pages), with their instructions and bundle bindings
* the links between members' Slack and Claude accounts

Deletion begins the moment Zoran confirms the disconnect and runs to completion in the background. There is no undo, so he should check with the workspace's users first.